The lawyer for a studio whose online game is aimed at young children is about to send players' data to an outside vendor. She asks which protections the vendor contract must include for those players.

The dpa-review skill in the privacy-legal plugin of Anthropic's claude-for-legal repository checks for the COPPA category: data from children under 13, collected by an operator of an online service that is directed to children or that has actual knowledge. When a Data Processing Agreement covers that data, the skill says it needs four things. Verifiable parental consent (VPC) must flow through the agreement. There must be retention limits and machinery for deletion on request. Behavioral advertising must be prohibited absent VPC.

The skill has Claude raise this before the clause-by-clause review, since an agreement that is complete under GDPR can still be COPPA-blind.